The log viewer at a code-review startup shows an entry for each time a colleague answered a case about flagged messages. It shows nothing for the many times people opened those cases, and the engineer suspects a broken filter.

The filter is fine. The Safety Cases API in Claude Models on Google Cloud (Anthropic managed) is split across two Google Cloud audit log types. Admin Activity logs record the `respond` route, and Data Access logs record the read routes:

```
Admin Activity
  POST /v1/compliance/review/cases/{id}/respond
Data Access
  GET /v1/compliance/review/cases
  GET /v1/compliance/review/cases/{id}
  GET /v1/compliance/review/notices
  GET /v1/compliance/review/items/{id}
```

Data Access logs are off by default, which explains the gap. The engineer has to turn them on before reads are recorded, then search both log types to see viewing and responding together.